**Q: How is the reference material in the Railway plugin for Claude Code organized? I'd like to know which topics it covers before I install it.**

The Railway plugin has five reference modules, which its marketplace listing says cover every aspect of Railway management. The first deals with project and service setup. The second covers code deployment, with build log streaming. The third handles environment and variable configuration, including template syntax. The fourth is operational monitoring, with metrics and log queries. The fifth provides direct access to Railway's API and documentation. Between them, the modules run from initial setup through deployment and configuration to monitoring a running service from Claude Code.